A new Claude message thread created from a `compaction` block, the summary returned by threshold compaction (beta `compact-2026-01-12`), is continued from the `id` of its first response. From then on, your own copy of the conversation begins at the `assistant` message containing that block. If a later request returns a 404 error, replay from that message.